**Halfway through a conversation, our user drops in a second spreadsheet. Must we start a fresh Claude Managed Agents session to include it? Our backend is Ruby.**

No, the open session can take the new file. Upload it, then add it as a session resource with `client.beta.sessions.resources.add`:

```ruby
require "pathname"

file = client.beta.files.upload(file: Pathname("second.csv"))

resource = client.beta.sessions.resources.add(
  session.id,
  type: "file",
  file_id: file.id
)
puts resource.id # "sesrsc_01ABC..."
```

The session ID is the first, positional argument, and `type:` and `file_id:` follow as keywords. What comes back is a resource object with an ID of its own, prefixed `sesrsc_`. That ID is separate from the file's ID, and it is the one you pass to `client.beta.sessions.resources.delete` if you detach the file later.